The morning-note skill in Anthropic's anthropics/financial-services repository specifies its deliverable in Step 4, Output. The note is produced as Markdown text for distribution by email or Slack, or as a Word document if formal distribution is needed. Length is capped at 1 page, and the skill gives its reason directly: "PMs and traders won't read more", where PMs are portfolio managers.